Enforcing a data policy inline on Claude traffic involves two groups in a Claude Enterprise organization. Security and compliance teams want the policy applied to governed requests before inference. Developers write the service that examines each request and decides whether it is allowed or denied. That service speaks HTTPS, and its operator can be the organization or the organization's security vendor. In Inference hooks, the feature that sends governed prompts out for this decision, the service is known as the AI security server.